**Q: Which proposal covers MCP Server Cards, and what timeline was set for it and for SDK support?**

The proposal is SEP-2127, titled "MCP Server Cards", which is pull request 2127 in the `modelcontextprotocol/modelcontextprotocol` GitHub repository. A SEP is a Model Context Protocol specification proposal, and this one is championed by @dsp-ant. In the MCP Server Card Working Group charter dated 2026-03-26, SEP-2127 was listed with the status Draft and a target of end of March. That charter also listed a second work item, a reference implementation in Tier-1 SDKs, targeted for end of April. No champion had been assigned to the SDK item, which was marked TBD. These were target dates, not confirmed deliveries.